**In the terminal I launch Claude Code with `--dangerously-skip-permissions`. Is there anything like that in Claude Desktop, and how do I switch it on?**

The counterpart in the Claude Desktop Code tab is a permission mode called Bypass permissions. How it becomes available depends on your plan.

On Pro, Max, and Ultra plans, you turn it on yourself. Enable "Allow bypass permissions mode" in **Settings > Code** or **Settings > Claude Code**.

On Team and Enterprise plans, organization policy controls the mode. An organization that wants to keep it off can set `permissions.disableBypassPermissionsMode` to `"disable"` in managed settings.